**Q: I heard these coding agents can run for hours on their own. True?**

Yes, with a condition. According to Anthropic, agentic coding tools like Claude Code can work for extended periods, maintaining context and building on previous work as they go. In the FAQ of its article "How to scale agentic coding across your engineering organization," Anthropic cited Rakuten's seven-hour autonomous refactoring session as a demonstration of sustained technical work without human intervention. The condition is that duration depends on the complexity of your task and the requirements of your project. Seven hours is therefore one company's example and not a standard run length for Claude Code.